Recordings released to the public afterwards, with no livestream, were Anthropic's stated plan for the sessions at its second event for independent developers and early-stage founders. Anthropic said the sessions would be recorded and become publicly available once the event was over. This applied to Code with Claude: Extended, whose London date was 20 May 2026.